Reading an organization's security control results does not cancel the attestations made on those controls, and it does not leave a saved copy of the results behind. Anyone who wants to compare this week's entries with last week's has to keep the earlier responses, along with their `evaluated_at` times. Both properties, storing no result and ending no attestation, describe a call to the Compliance API's Security posture endpoint at `GET /v1/compliance/organizations/{organization_id}/security_posture`.